**Fields and limits for `"source": "command"` in a Claude Code marketplace entry?**

A `command` plugin source, which gets the plugin directory from a tool on the user's machine, takes three fields:

- `command` is a shell command that prints the plugin directory's absolute path as one line and exits 0. Write it in printable ASCII, in at most 500 characters, with no run of four or more spaces.
- `timeout` is a whole number of seconds from 1 to 600, and it defaults to 60.
- `mode` is `copy`, the default, or `link`. Claude Code refuses to install a link-mode plugin on Windows.

```json
{
  "name": "formatter",
  "source": {
    "source": "command",
    "command": "my-tool claude-plugin-path",
    "timeout": 120
  }
}
```

This entry allows 120 seconds and uses copy mode.